**Stated limits of the Claude Enterprise security features announced November 5, 2026**

Anthropic attached a boundary to several of the Claude Enterprise security features it described on November 5, 2026.

**Member sign-out leaves some things running.** One Admin API call, in beta at the announcement, ends a member's sign-in sessions on every browser and device, and apps like Claude Code must sign in again. API keys, cloud sessions already running, and scheduled routines are not ended. The member stays in the organization and can sign in again afterwards.

**The security center is not a certification.** This Organization settings page compares settings with Anthropic's recommended configuration, and it can be downloaded as a report for auditors and stakeholders that marks which controls were checked automatically and which an Owner confirmed. Anthropic calls it guidance based on its recommendations, not a guarantee of compliance with any law or standard.

**EDR covers only the local virtual machine.** Working locally, Cowork and unified Claude run shell commands and code in an isolated virtual machine. An organization's Endpoint Detection and Response (EDR) sensor can run there and report to the security team's existing console, but it does not cover Cowork sessions in the cloud.

**Centralized management setup is permanent.** An admin of any organization under the company's parent organization proposes the parent organization admins at admin.claude.com, admins of the other organizations review and approve, and the last approval completes a setup that can't be undone. Anthropic advises identifying those admins beforehand.

**Parent roles stop at the organization by default.** Each organization keeps its members, roles, settings, and controls such as tenant restrictions and session duration. Compliance API keys created at the parent can still read data across organizations.